Sales reps at a software reseller complain that they can't stop Claude from checking with them before a routine Microsoft action they use all day. Their Owner wants to leave that decision to them.

On Team and Enterprise plans, the matching setting in the Microsoft 365 connector is **Always allow**, chosen in the tool's row under **Organization settings > Connectors** > **Microsoft 365** menu > **See details**. It lets members choose how Claude uses the tool, as far as the organization's other settings and Anthropic's limits allow. In **Auto**, Claude can use the tool without asking.

The change can take hold quickly: if a member chose **Always allow** for that tool before, Claude can stop asking that member right away.